An on-call engineer at a freight-claims letter service is writing a checklist titled "customer's Claude credential died early." In Claude Platform OAuth (beta), five events revoke the tokens of a `billing:attribution` connection (the link that bills a customer's Claude organization), including the current access token:

1. The customer or the app unlinked.
2. The customer approved a new authorization request with different scopes for the same user profile, and the app exchanged its code. The new connection replaces the old one.
3. The workspace that the tokens run in was archived.
4. A refresh token that a refresh had already replaced was sent again more than 30 seconds later.
5. The app revoked one of the connection's tokens at `https://auth.claude.com/v1/oauth/revoke`.

Items 2, 4, and 5 involve requests from the app itself, so its own logs are a useful place to check.